General availability on all paid Claude plans came to Anthropic's Outlook add-in on December 16, 2026, putting it alongside the Claude add-ins for Excel, PowerPoint, and Word. That day's news had two further parts, since Anthropic had also redesigned how tracked changes are handled in Word and improved deck building in PowerPoint. All three items appeared in a post titled "Advancing Claude for Microsoft 365", and the newly available product is named Claude for Outlook.